Two days after an acquisition closes, a legal operations manager lists what she must do over the coming months: set up a plan, sort the inherited contracts, report progress, record changes and hand data to colleagues. She wants to know which command handles each job.

The integration-management skill in the corporate-legal plugin (Anthropic's anthropics/claude-for-legal repository) has five modes, each selected by a flag:

- `--init` reads the purchase agreement and builds the phased workplan and consent tracker.
- `--contracts` imports a contract list from a repository or an upload, then tiers and classifies it.
- `--report` generates a status report.
- `--update` takes a manual update or parses an uploaded status document.
- `--export` produces a CSV or table export.

Setting up the plan starts with this command:

```
/corporate-legal:integration-management --init [--deal [code]]
```

Her other four jobs use the same command with a different flag.